Visitors to a city zoo can ask a kiosk assistant about their bookings. The MCP server behind it (a remote service that offers tools) also has tools for rescheduling and refunds. The Go developer's current fix is a line in the prompt asking the model to stick to searching.

The MCP connector (beta) on the Claude API handles this in configuration, through allowlist mode: everything starts off, and each permitted tool is switched on by name. In the Go SDK, set `Enabled: anthropic.Bool(false)` in the toolset's `DefaultConfig`, then add an entry with `Enabled: anthropic.Bool(true)` to `Configs` for every tool the kiosk may use.

```go
&anthropic.BetaMCPToolsetParam{
    MCPServerName: "my-server",
    DefaultConfig: anthropic.BetaMCPToolDefaultConfigParam{Enabled: anthropic.Bool(false)},
    Configs: map[string]anthropic.BetaMCPToolConfigParam{
        "search_tickets": {Enabled: anthropic.Bool(true)},
    },
}
```

The request also defines `my-server` in `MCPServers`, lists `anthropic.AnthropicBetaMCPClient2025_11_20` in `Betas`, and is sent with `client.Beta.Messages.New`.